MGT Quoting is a Claude marketplace plugin that lets licensed insurance agents quote MGT small-business commercial insurance from Claude, and it stores its results with MGT. Each quote created through the plugin is saved to the agent's MGT agency account. Because of that, the agent can pick the quote up in the MGT agent portal.